**Where `memstore_...` and `mem_...` IDs go on Amazon Bedrock**

An ID that begins with `memstore_` names a memory store, while an ID that begins with `mem_` names a single memory, meaning a text document at a path in a store. Fetching a memory from the Claude API on Amazon Bedrock takes one of each, written as strings in the URL path:

```
/anthropic/v1/memory_stores/{memory_store_id}/memories/{memory_id}
```

The `memstore_...` value goes in the path parameter `memory_store_id`, and the `mem_...` value goes in `memory_id`. These are the path parameters of the beta Retrieve a Memory endpoint.